**Nothing pauses on the server side**

Mei writes an assistant for a materials lab, where one tool starts an instrument run. When the model signals that it is idle, she expects the HTTP call to stay open until the measurement arrives. Her code has no timer of its own.

That signal is a call to the wait tool (`type: "wait_20261101"`, `name: "wait"`) in the Claude beta Messages API, and the API does not wait after it. Mei's code owns the pause and sends the next request when one of these happens:

- A result from a running tool call is ready.
- Any `timeout_seconds` in the `wait` call's input has passed.
- Her own `max_wait_seconds`, an optional limit on the tool declaration, has passed.

In that next request she answers the `wait` call with its own `tool_result` and includes every result that is ready.